Rare, short pauses can be bridged more cheaply by re-reading a cached prefix than by paying the 1-hour cache's higher write price, provided reads are cheap. They cost 0.05x the input price on Claude Sonnet 5.5 and Claude Opus 5.5. At default effort, Anthropic found this approach 8% to 16% cheaper than the 1-hour prompt cache on Sonnet 5.5 and 8% to 13% cheaper on Opus 5.5. The technique is the 5-minute cache kept warm by keep-alive requests. It applies when just 1 or 2 gaps in 20 last between 5 minutes and an hour and none exceeds about half an hour.